**Connecting Claude to outside retrieval tools**

Sending a query to one of several indices is the job of LlamaIndex's `RouterQueryEngine`. Breaking a complex query into sub-questions over multiple documents falls to LlamaIndex's `SubQuestionQueryEngine`. Both appear in Claude Cookbook integration recipes for retrieval-augmented generation (RAG) from February and March 2024. In that same group, a chatbot with tech news as its knowledge base uses MongoDB, RAG agents use LangChain v1, and semantic search over a vector database uses Pinecone.